**Will `ex*.com` be ignored or will it break the request?** We own several domains that start with the same letters, and I hoped one pattern could cover them all in `blocked_domains`. Worst case, I figured it would just match nothing.

It breaks the request. The Claude API rejects invalid domain formats at request time with a 400 `invalid_request_error`, and `ex*.com` is invalid.

In `allowed_domains` and `blocked_domains` entries for Claude's web tools, a wildcard (`*`) may appear only in the path after the domain. Valid forms include `example.com/*` and `example.com/*/articles`. Forms such as `ex*.com` and `*.example.com` put the asterisk in the domain and fail. List your domains individually. Also note that entries with a path never match a web fetch URL.